**Questions and Answers on Using Scribe MCP with Claude**

*What can Claude do after Scribe MCP is connected?*
Scribe MCP, listed in the Claude marketplace, lets Claude search Scribe guides and documents, explore mapped workflows and review ranked automation opportunities. The listing says that this helps users decide what to automate next or give agents grounded context.

*How does the connection authenticate?*
Authentication in Scribe MCP uses OAuth.

*Does Claude gain access to everything that an organization keeps in Scribe?*
No, its view is limited to the user's own. Scribe MCP respects existing Scribe permissions, and the listing states the rule this way: "Claude only sees the teams, documents, and workflows visible to you." Two colleagues with different Scribe permissions would therefore expose different material to Claude.

*How many tools does Scribe MCP list?*
There are 11 tools in total.

*Which of them concern documents?*
Five tool names refer to documents. They are `search_documents`, `list_all_documents`, `read_document`, `show_document` and `update_document_sharing`.

*Which tools concern teams?*
The listing includes `list_teams` and `list_team_folders`. Because Scribe MCP follows the user's permissions, the teams that Claude sees are the ones visible to that user.

*Is there a tool for feedback?*
Yes, `send_feedback_to_scribe` is one of the 11 tools in the Scribe MCP listing.